**A prefix marked "No" by Anthropic may have been added since**

Routing prefixes on Amazon Bedrock are not fixed for a Claude model's whole life; AWS adds more over time. As a result, Anthropic's table showing which model takes `global`, `us`, `eu`, `jp` or `au` can disagree with what AWS shows. To see each inference profile ID next to the regions where it works, or to learn whether any region accepts the unprefixed base model ID by itself, open that model's entry in AWS's Anthropic model cards.